**I'm new to administering Claude Desktop on 3P. What should be done before I touch the Enterprise Admin Console to point everyone at Claude Platform on AWS?**

Three things come first. Update every device to Claude Desktop 19.9903.0 or later. Allow network access from your devices to the Claude Platform on AWS hosts. Then prepare your authentication method (AWS sign-in, an AWS profile, or a helper script, since the console doesn't store API keys) and test the connection in the app on a device that the console doesn't manage. The in-app test is the **Test connection** button in the window at **Developer > Configure Third-Party Inference…**.

After that, enter the connection on claude.ai under **Organization settings > Desktop 3P > Connection**.